An interactive fiction studio wrote dropped-connection handling while its game ran on a Claude 4.5 model. The code saves the half-finished chapter and puts it at the start of a new assistant message. The team is now moving to `claude-opus-5-6` and wonders whether that handler can stay.

It needs one change. Claude 4.5 and earlier models resume an interrupted Messages API stream from a partial response placed at the beginning of a new assistant message. Claude 4.6 and later models take the partial response in a user message, together with an instruction to continue. In Python, the message list for the newer model looks like this:

```python
partial = "The lighthouse door creaked open, and"

messages = [
    {"role": "user", "content": "Write the next chapter."},
    {
        "role": "user",
        "content": f"Your previous response was interrupted and ended with {partial}. Continue from where you left off.",
    },
]
```

Capturing the partial text and resuming the stream work as before.